If a project in claude.ai chat or Cowork collects your conversations and reference files but never starts threads, it isn't the newer kind in which Claude coordinates a stream of tasks as parallel sessions. That newer kind is Claude Code Projects, in public beta for Pro, Max, Ultra, Team, and Enterprise plans. The earlier, thread-free kind goes by the name classic projects.